**Overriding the download value while leaving existing configuration alone**

An administrator may want to fix what Claude Desktop users can download from SSH hosts and WSL Code sessions without displacing the configuration that the user or the Enterprise Admin Console supplied. A device management profile restricted to app-behavior keys does this. Its download value outranks whatever the console, a bootstrap server, or the in-app configuration window says, and the user's or console's configuration is retained. Adding an inference provider or bootstrap key to the profile ends this precedence. The key to place in the profile is `remoteFileDownloads`, on version 5.1231.0 or later.